**I gave a workspace 6,000 requests per minute although our org has 4,000, and the call succeeded. Did I just get a free increase?**

You didn't. When a workspace override exceeds the organization's limit for the same limiter type, the Claude Rate Limits API saves your number but enforces whichever of the two is lower. Your workspace is therefore still held to 4,000 requests per minute. The response from the Set Workspace Rate Limits endpoint shows both figures, with the organization's value in `org_limit`:

```json
{
  "type": "requests_per_minute",
  "value": 6000,
  "org_limit": 4000,
  "source": { "type": "workspace" }
}
```

If your provisioning script reports effective limits, have it compare `value` with `org_limit` and use the smaller one. Setting workspace limits isn't available on Claude Platform on AWS.